# Worked example: a sandboxed coding job moves to Claude Agent SDK for TypeScript 0.3.326

A team runs a refactoring job with the `sandbox` option on. The job runs shell commands, reads the history of a second repository and calls `rewindFiles()` when its tests fail. After moving from 0.3.323 to 0.3.326, three steps behave differently.

**Step 1: the shell commands are no longer approved automatically.** The cause is version 0.3.325, which ended auto-approval of sandboxed Bash commands by default. The team wants the old behavior for this job, so it sets:

```typescript
autoAllowBashIfSandboxed: true
```

Without that setting, sandboxed commands are not auto-approved.

**Step 2: reading the second repository needs permission.** The git commands change nothing, yet they now enter the permission flow. This also came with 0.3.325: a read-only git command is not auto-approved when its repository is neither the working directory's, an additional directory's nor a trusted one. The second repository is none of these. The team can answer the permission request or add the repository as an additional directory.

**Step 3: the rewind is incomplete.** The job runs on Linux. Version 0.3.326 changed `rewindFiles()` on macOS, Linux and WSL so that, with the sandbox on, it leaves some files untouched and reports them as skipped. The job had assumed that every file was restored. The team now reads the skipped files after each rewind and stops the retry when any are reported, so that a second attempt does not start from half-restored code.